`/claude-api prompt-audit` is one of the Claude API skills Anthropic described as recently released in an article dated October 22, 2026. It can flag instructions that were written for older models, and it looks for them in three places: prompts, skills and tool descriptions. Along with flagging such instructions, the skill proposes fixes, which it presents as a diff showing the suggested changes to the text.